**Error codes of List Bundle Targets**

List Bundle Targets, the beta Claude Tag endpoint at `GET /v1/organizations/claude_tag/bundles/{bundle_id}/targets` in the Claude API, has four specific error codes. All of them come with HTTP status 403:

- `api_key_scope_missing`
- `claude_tag_writes_not_enabled`
- `compliance_configuration_restricted`
- `organization_level_scoped_api_key_required`

The code appears in the response body as the value of `error.details.error_code`. General HTTP errors of the API are possible on this endpoint as well.